**Decision Guide: Which Move Fits Each Stage of a Research Presentation in Claude.ai**

Building a presentation from a research paper with Claude involves several small choices about what to delegate and which feature to use.

| Situation | What to do |
|---|---|
| Research files are in Google Drive | Enable the Google Drive integration so that Claude pulls relevant files without manual uploads. |
| No outline exists yet | Let Claude quickly outline the important sections, saving time otherwise spent copying and pasting content. |
| The first pass needs a larger structural change | Iterate with Claude. |
| A color or small detail needs a tweak | Make the change yourself. |
| You want to know whether your spoken explanation is clear | Use voice mode on a mobile device. |
| You expect hard questions afterward | Ask Claude to anticipate questions, counter-arguments and opposing viewpoints. |

The dividing line for edits is size. Claude takes the heavy lifting, which means the initial outline and the big structural revisions, and the presenter handles fine adjustments. This is a recommendation rather than a limit, since Claude can also adjust color schemes, regenerate sections or restructure content on request. Whenever you hand a revision to Claude, be specific about what should change.

The last two rows concern delivery. Voice mode transcribes the presentation as you speak it aloud, and Claude comments on clarity, missing nuances and emphasis, so that weak explanations surface before the real talk. Q&A preparation works differently: Claude predicts what professors or other listeners might ask, you give your own responses, and Claude helps strengthen those answers.